**Am I right that the social-content-engine skill won't promote stuff I've sold out of?**

Yes. The skill, from Anthropic's small-business plugin, checks Shopify's `variants[].inventory_quantity` field to decide whether a product should be featured at all. Claude is told to skip products that are out of stock, and also products whose inventory is too thin to hold up if the post succeeds. The Shopify reference puts the reason bluntly: "A sold-out product featured on a Tuesday is a customer complaint on Wednesday." Picking products worth posting is the first step the skill lists for turning a product into a post.